The county fair has been pushed back by six weeks, and so has the launch of its Claude-powered schedule helper. The developer remembers giving the helper's credential a short life that ends around the original dates, and he goes looking for a way to stretch it.

No such edit exists. How long a Developer API key lasts is decided by the **Expires** setting in the Claude Console's **Create key** dialog, and that value can't be changed later. To cover the new dates, he opens `platform.claude.com/keys/api-keys`, clicks **Create key**, and picks an **Expires** value that reaches past the rescheduled fair. The Console displays the full new key only once, so he copies it into safe storage immediately and puts it in `ANTHROPIC_API_KEY`, which the SDK and the CLI read.